To find out whether an agent credential vault has been archived, read `archived_at`: it is null for a vault that is not archived and otherwise gives the time of archiving. The vault's unique `vlt_...` identifier is in `id`, and two RFC 3339 timestamps are in `created_at` and `updated_at`. These four Strings are the read-only attributes of `anthropic_beta_vault` in the public beta Anthropic Terraform provider.